**Q: I'm new to building Claude Code plugins. Are there standard shapes that plugin slash commands tend to take, so I'm not starting from a blank file?**

Yes. The plugin-features reference of the command-development skill, found in Anthropic's plugin-dev plugin in anthropics/claude-plugins-official, describes five patterns and says when each fits:

1. Configuration-based commands load plugin-specific configuration and suit commands that need consistent settings across invocations.
2. Template-based generation uses plugin templates for standardized output.
3. Multi-script workflows orchestrate several plugin scripts for complex workflows with multiple steps.
4. Environment-aware commands behave differently per environment.
5. Plugin data management covers commands that need persistent data storage.

The example for each pattern reaches the plugin's files through `${CLAUDE_PLUGIN_ROOT}`, the environment variable that resolves to the absolute path of the plugin directory.